An approval bot for spend limit increases in Claude Enterprise first fetches members' requests and compares them with each member's current limit, then records a yes or no. The fetching uses `read:spend_limits`, and the decision uses `write:spend_limits`, a scope that can also set or clear a per-user limit directly. Both are Spend Limits API scopes, and the bot's Enterprise Admin API key needs the pair.